**Worked example: a quarterly deck with the Claude Slides template**

Priya has a quarterly report in a chat with Claude on the web and needs a presentation. She uses Slides, the artifact template that turns notes, reports, or work already in a chat into a deck. An artifact is shareable work that Claude opens beside the conversation.

1. **Start.** Priya selects "Output" in the message box and chooses Slides. Asking for a deck in the chat or picking the template in the Artifacts tab would also work.
2. **Match the brand.** Her team has set up a design system. Decks and designs can use one, so her slides pick up its colors, fonts, and components.
3. **Edit.** She asks Claude to shorten slide four, then fixes a heading by editing the slide herself. Direct editing works because the deck came from a template, and the artifact updates live either way.
4. **Try another angle.** Wondering whether a regional breakdown would work better, she edits an earlier message. That creates a different version of the chat with its own artifacts, and the first deck isn't lost.
5. **Deliver.** She can present without leaving Claude. For a colleague, she clicks "Export," which offers PowerPoint and PDF or sends editable files straight to Google Slides.
6. **Find it later.** The deck is saved to Artifacts (claude.ai/artifacts) with everything else she has made.

Had she needed a written summary, the Docs template would give her a living document to write with Claude and her team in real time, exportable to Word, PDF, Markdown, or Google Docs. A one-pager or landing page would call for the Design template, which exports as a .zip, PDF, PowerPoint, or standalone HTML, or goes straight to another tool.